**`Authorization` and `Proxy-Authorization` at a self-hosted Agent Proxy**

`Authorization` and `Proxy-Authorization` are headers that a Claude Tag self-hosted Agent Proxy removes before sending Anthropic its check, the description of a session's request that precedes forwarding. For `Authorization`, Anthropic receives the header's name and not its value. When the proxy forwards the `Authorization` header, the only recipient is the request's own host. A credential for the session still reaches Anthropic, carried in a field of its own. The self-hosted Agent Proxy runs in your network for sessions in a self-hosted environment and is in public beta.